**Decision guide: changes that get special handling in `/litigation-legal:customize`**

The customize skill in the litigation-legal plugin (part of Anthropic's claude-for-legal repository) edits a lawyer's practice profile. Four kinds of request call for more than a routine write, and these questions identify them.

**Does the change touch company name, industry, jurisdictions, practice setting or stage?** Those values live in the profile that the plugins share. Claude writes them to `~/.claude/plugins/config/claude-for-legal/company-profile.md` and tells the user:

> This change affects all 12 plugins — any plugin that reads your jurisdiction footprint now sees [new value].

**Is the user trying to remove something?** Deleting a section is never allowed. For a matter type the user wants out of scope, Claude offers the marker `[Not currently handled]` and spells out how intake routing will differ.

**Would the new value clash with another part of the profile?** Claude flags the tension. One example is a side set to plaintiff-only next to an outside counsel roster that is defense-only. Another is a "high volume" portfolio that has no matter workspaces set up.

**Would the change weaken a safeguard?** Claude flags guardrail degradation. The skill calls four protections load-bearing and says not to remove them:

- the FRE 408 / privilege gate on `/demand-draft`
- the privilege header placed on matter outputs
- source attribution tags
- `[verify]` tags on cited authorities

Two more elements are also described as load-bearing: the `[review]` flag and the "do not file without attorney review" framing. These fit the plugin's stated position that every output is a draft for attorney review rather than a legal conclusion.